**Costs of `snapshot` set to false in production**

`snapshot` set to false on a Claude Agent SDK system prompt turns off recording, so Claude Code rebuilds the prompt on every request instead of reusing the one from the session's first request. Resuming a session with a different `append` or custom prompt then has two costs. The next request can't reuse the session's prompt cache. Also, if the API enforces preserved thinking, Claude loses its thinking from earlier turns. For these reasons recording should stay on in production, in both TypeScript and Python apps.